A developer at an online furniture store has just signed in with the CLI to look at shopping-assistant messages that Anthropic flagged. Her shell startup file exports an API key for everyday development, and she wonders which credential her Python script will end up using.

On Claude Platform, flagged messages are read through the Safety Cases API (beta, part of the Compliance API) with a `flagged_messages:read` access token. The CLI and the SDK take that token from the sign-in or from Workload Identity Federation settings. Environment variables can override it, so she clears them first:

```bash
unset ANTHROPIC_API_KEY ANTHROPIC_AUTH_TOKEN
```

Any other variable that overrides the token must be unset as well. The Python SDK client is then created with no key argument:

```python
client = anthropic.Anthropic()
item = client.beta.compliance.review.items.retrieve("msg_01XFDUDYJgAACzvnptvVoYEL")
```